**Speaking only finished sentences from a Claude stream**

Streamed text from Claude can stop partway through a sentence, and only finished sentences should be synthesized. The Python code in the Claude Cookbook's ElevenLabs voice assistant notebook, published November 24, 2025, splits its text buffer on `.`, `!` and `?`. All pieces before the final one count as complete and are sent to ElevenLabs text-to-speech. The final piece stays behind so that later text from `claude-haiku-5-5` can be added to it, which is the job of `sentence_buffer = sentences[-1]`.

```python
sentences = re.compile(r"[.!?]+").split(sentence_buffer)
for i in range(len(sentences) - 1):
    complete_sentence = sentences[i].strip()
    # send to text-to-speech when not empty
sentence_buffer = sentences[-1]
```